**`anthropic-beta`, `thinking.block_binding` and `input_transformations` in a gateway**

These three items need to pass untouched through any library, proxy or gateway in front of the Claude API. Forward the caller's `anthropic-beta` values and `thinking.block_binding` unchanged, and hand `input_transformations`, the response field that reports dropped thinking, back to the caller. Anything the intermediary rewrites becomes an edit that its users can neither see nor fix. An options schema that rejects unknown keys also does harm, because it blocks callers from choosing `"drop_block"`.